**Matching an authentication method to a Claude platform**

The credential in a file metadata request shows which platform it targets. An `api-key` header points to Microsoft Foundry, and SigV4 signing points to Claude Platform on AWS. Two platforms use `Authorization: Bearer`, with different tokens: a gcloud access token means Google Cloud (Anthropic managed), while an API key means the Claude API at `api.anthropic.com`. These are the four platforms with example calls for Get File Metadata, the beta endpoint defined as `GET /v1/files/{file_id}`.